On a code-review bot, the dashboard shows a puzzling bump: whenever a retry sends a conversation from Claude Fable 5.2 to a backup model, that turn is slower and pricier, yet no error is logged.

Dropped reasoning can explain it. When a router switch, a client-side retry or a classifier refusal fallback moves a conversation from Claude Fable 5.2 to another model, Claude Fable 5.1 included, the API drops the thinking blocks that model can't read. The request succeeds, and the dropped input tokens aren't billed. The new model then works without that reasoning, which can raise cost and latency on the first turn after the switch.

To make the drops visible, send this beta header:

```text
anthropic-beta: thinking-binding-controls-2026-08-01
```

With it, `input_transformations` lists each dropped block with `reason: "model_binding_mismatch"`, which the bot can log beside its retry events.